**Revoke** is the menu action for withdrawing a credential from a Claude Enterprise MCP tunnel. It sits in the three-dot menu of each connect token and each certificate authority (CA) on the tunnel's page. An Owner, meaning someone with the Owner or Primary Owner role, reaches that page through **Organization settings > Tunnels** in claude.ai (https://claude.ai/admin-settings/tunnels). When rotating a credential, deploy its replacement before the old one is revoked.